Months after setting up trace export, a solo maintainer finds that the API has stopped accepting one of the beta values she listed on that resource. She wonders how to fix it and whether the export will be rebuilt.

The value lives in the optional `betas` argument of `anthropic_beta_telemetry_destination`, in the Anthropic Terraform provider. It is a list of strings to send in the `anthropic-beta` header, in addition to the provider's own `betas`. Changing only this list updates the resource in place, so the destination is not replaced.

When the API stops accepting a value, the fix has two steps. She corrects the list in the configuration, and then she runs:

```sh
terraform apply -refresh=false
```